Turning a one-time company search into a pipeline that can be revisited and monitored over time depends on being able to save companies at the moment they are found. Crunchbase MCP, Crunchbase's offering in the Claude marketplace, supports this through saved lists. The tools it exposes for lists all start with `cb_list_`, and there are four of them: `cb_list_add_entities`, `cb_list_create`, `cb_list_get` and `cb_list_query`.